# How to create a Managed Agents session on Claude Platform on AWS with curl

These steps call the Create Session endpoint of Claude Managed Agents (beta) through Claude Platform on AWS.

1. **Build the URL from your region.** Send a POST request to `https://aws-external-anthropic.$AWS_REGION.api.aws/v1/sessions`. Because the AWS region is part of the hostname, set `AWS_REGION` first.
2. **Sign the request.** This platform authenticates with SigV4, the AWS request-signing scheme, in place of the `Authorization: Bearer $ANTHROPIC_API_KEY` header used with `https://api.anthropic.com`. Give curl the `--aws-sigv4` option and pass your access key ID and secret access key, joined by a colon, to `--user`.
3. **Add the session token.** The AWS session token accompanies the key pair in its own header, `x-amz-security-token`.
4. **Name the workspace.** Put the workspace ID in the `anthropic-workspace-id` header.
5. **Describe the session.** Supply the agent, the environment that defines the container configuration, a first event and a title in the JSON body.

The complete command:

```bash
curl https://aws-external-anthropic.$AWS_REGION.api.aws/v1/sessions \
    -H 'Content-Type: application/json' \
    -H 'anthropic-version: 2026-10-21' \
    -H 'anthropic-beta: managed-agents-2026-04-01' \
    --aws-sigv4 "aws:amz:$AWS_REGION:aws-external-anthropic" \
    --user "$AWS_ACCESS_KEY_ID:$AWS_SECRET_ACCESS_KEY" \
    -H "x-amz-security-token: $AWS_SESSION_TOKEN" \
    -H "anthropic-workspace-id: $ANTHROPIC_AWS_WORKSPACE_ID" \
    -d '{
          "agent": "agent_011CZkYpogX7uDKUyvBTophP",
          "environment_id": "env_011CZkZ9X2dpNyB7HsEFoRfW",
          "initial_events": [
            {
              "content": [
                {"text": "Where is my order #1234?", "type": "text"}
              ],
              "type": "user.message"
            }
          ],
          "title": "Order #1234 inquiry"
        }'
```

Five shell variables feed this command: `AWS_REGION`, `AWS_ACCESS_KEY_ID`, `AWS_SECRET_ACCESS_KEY`, `AWS_SESSION_TOKEN` and `ANTHROPIC_AWS_WORKSPACE_ID`. The region appears twice, once in the hostname and once in the signing string. Replace the agent and environment IDs with your own.